# Worked example: a proposal block in Claude for Manufacturing

Claude for Manufacturing is a plugin of skills for plant work, and every skill that would change something pauses for the user's approval first. Its shared style file, `shared/artifact-style.md`, defines a component for that pause, called the proposal block. When a skill proposes a correction that it will not apply without a yes, the proposal is visible on the HTML artifact page as well as in chat.

The style file illustrates the block with a part-number fix:

```html
<div class="panel proposal">
  <span class="status status--warn">Awaiting approval</span>
  <h3>Strip revision suffix</h3>
  <p>37 records match if the <code>Rev 2</code> suffix is stripped from the
     quality export's part numbers. Revision data exists on that side only and
     would be preserved in a separate column.</p>
</div>
```

The wrapper is a panel with the extra class `proposal`. Inside it sit a warning pill reading "Awaiting approval", an `<h3>` that names the fix, and a paragraph of explanation.

A proposal has to state four things: what was found, what the fix would do, how many records it affects, and what it would change them to. In the illustration, the finding is a `Rev 2` suffix on the quality export's part numbers, and the fix strips it. The count is 37 records, which would then match, with the revision data kept in a separate column.

The page ends with the house footer, which is quiet, small and set in the `--text-xs` size token. It names the skill that produced the page:

```html
<footer class="page-footer">Generated by <strong>data-consolidate</strong> — Manufacturing</footer>
```